A Go developer at a wedding-planning platform is porting a colleague's Python prototype. The prototype gives an agent a lasting place for each couple's choices, and the developer needs to know which value links that place to a conversation.

The prototype uses a memory store, the beta Claude Managed Agents feature for keeping text documents across sessions. In the Python SDK, creation takes a name and a description:

```python
store = client.beta.memory_stores.create(
    name="User Preferences",
    description="Per-user preferences and project context.",
)
print(store.id)  # memstore_01Hx...
```

The returned `id`, which has the form `memstore_...`, is what gets passed when the store is attached to a session. For the port, capitalization matters: the Go SDK spells these fields `Name`, `Description` and `ID`, and the C# SDK does the same.